Higgsfield, according to its Claude Marketplace listing, lets a user take an idea through to a film or campaign in one place, generating visuals and refining them along the way. The listing also says that videos and images can be created with leading generative models inside a single workspace.